Before Monday's meeting, a sales director at a freight brokerage asks her analyst how fast customers are signing and how much money is tied up in unsigned paperwork. She also tends to ask how any number was worked out.

The analyst can turn to `pandadoc-signing-velocity`, a skill in the PandaDoc plugin from the Claude marketplace. It builds a signing pipeline report with four kinds of content: status counts, average time to sign, value in flight (the worth of documents still in progress) and documents that are stuck.

According to the plugin's listing, the figures are computed client-side, and the report states the sample size and the method. When the director asks how many documents lie behind the average time to sign, the analyst can point to the stated sample size.